# When the Single-Cell Reference Fails: Troubleshooting Spatial Deconvolution in the scvi-tools Skill

Spatial transcriptomics platforms such as Visium measure gene expression at fixed locations called spots, and many platforms have multi-cellular resolution. Deconvolution estimates the proportion of each cell type at each spot. In scvi-tools this is the job of DestVI, which depends on a single-cell reference: a dataset with raw counts and cell type annotations, on which a CondSCVI model is trained first.

Anthropic's bio-research plugin, in the GitHub repository anthropics/knowledge-work-plugins, contains an scvi-tools skill whose guide `spatial_deconvolution.md` includes a troubleshooting table for spatial transcriptomics analysis. The table pairs a cause and a solution with each of five issues: few common genes, poor deconvolution, all spots assigned the same type, NaN proportions and slow training. Two of those entries turn on whether the single-cell reference suits the sample.

**Mismatch.** The guide attributes poor deconvolution to a single-cell reference that doesn't match the spatial sample. Its solution is to use a tissue-matched reference.

**Incompleteness.** When cell type proportions come back as NaN ("not a number"), the guide names missing cell types as the cause. The fix it gives is to ensure that all expected cell types are in the single-cell reference.

These are separate requirements. The first concerns which tissue the reference represents, and the second concerns which cell types it contains. The guide's loading step prints the reference's annotations, which shows the types that are present:

```python
adata_sc = sc.read_h5ad("reference_scrna.h5ad")

print(f"Reference cells: {adata_sc.n_obs}")
print(f"Cell types: {adata_sc.obs['cell_type'].nunique()}")
print(adata_sc.obs['cell_type'].value_counts())
```

Here `sc` is scanpy, imported with `import scanpy as sc`.